As a Claude feature, search result content blocks reached Amazon Bedrock on November 21, 2025. Anthropic made them available on that platform with no beta header required. From that date, a request to Claude through Amazon Bedrock could contain search result content blocks without a beta header to enable them. The November 21, 2025 announcement concerned Amazon Bedrock specifically.